**Q: I'm new to Anthropic's Engineering plugin. Am I right that asking something ordinary like "how should we test" this feature is supposed to bring up its testing skill?**

Yes. The testing-strategy skill in the Engineering plugin (repository anthropics/knowledge-work-plugins) lists "how should we test" among its trigger phrases, the wordings that its description names as cues for using it. The other four are "test strategy for", "write tests for", "test plan" and "what tests do we need".

Those exact phrases are not the only route. The description also says that the skill applies when the user needs help with testing approaches, coverage or test architecture, so a request on one of those topics falls within its scope even when it is worded differently.